Control Plane is a plugin on the Claude marketplace, listed at claude.com/marketplace/plugins/controlplane under the tagline "Deploy, scale, and debug cloud apps from one platform". According to its listing, Control Plane runs containerized apps in five kinds of location and treats them as one platform: AWS, GCP, Azure, Oracle Cloud, and hardware that the user owns.